A sales coach at an insurance broker notices that her best rep uses the same phrase whenever a prospect hesitates. She asks whether one star's habit counts as the company's way of speaking.

The confidence scoring guide in the Brand Voice plugin, Tribe AI's plugin for Claude Cowork, covers this under Language Patterns, the recurring ways of speaking drawn from transcripts. A pattern is High when it is observed in 5+ calls across multiple speakers. It is Medium when observed in 3-4 calls or when it comes from a single top performer. It is Low when observed in only 1-2 calls.

Her rep's phrase rates Medium, since it comes from a single top performer. For High, the pattern has to show up in at least five calls and from more than one speaker.